**Q: Am I right that the Zoom plugin's CSV export relies on a library instead of joining strings with commas by hand?**

That's correct. The CSV export example in the usage reporting guide of the Zoom plugin for Claude uses the `json2csv` Node package. It creates a `Parser`, passes it `flatMeetings` (the array of meeting records already flattened to simple fields), and receives the CSV text. Node's `fs.writeFileSync` then writes that text to `outputPath`, the third argument of `exportMeetingsToCSV(fromDate, toDate, outputPath)`, and the function returns the path.

```javascript
const { Parser } = require('json2csv');
const fs = require('fs');

// inside exportMeetingsToCSV
const parser = new Parser();
const csv = parser.parse(flatMeetings);

fs.writeFileSync(outputPath, csv);
return outputPath;
```